A community theater's volunteer developer accepted the installer's defaults when linking Claude to the props inventory, so the certificates were generated automatically. Now the install has to move to the right identifier, where earlier experiments left certificates behind.

The link is a Claude Enterprise MCP tunnel, and its setup component created the certificate authority (CA). On the correct tunnel, that CA needs two things: room under the tunnel maximums and a setup token.

An Owner checks **Certificates** on the correct tunnel's page in claude.ai. If two other CAs are listed there that aren't revoked, an unused certificate on that tunnel is revoked to make room. Next, the developer asks the Owner for a setup token on that tunnel. On Helm, the token is then stored in the Secret `tunnel-setup`. These steps don't apply to an operator who supplied the CA or server certificate.